**Q: `id` versus `display_name` on tunnels in Terraform: what's the difference?**

One identifies the tunnel, and the other labels it for people. In the `anthropic_beta_tunnels` data source of the Anthropic Terraform provider (`anthropics/anthropic`, in public beta), each entry in `items` has both as read-only String attributes.

The `id` is the tunnel's unique identifier, and it is prefixed with `tnl_`. The `display_name` is a human-readable name of 1-255 characters, and it is null if unset. A configuration that reads `display_name` should allow for that null case, because a listed tunnel may have no name at all. When you need to refer to one specific tunnel, `id` is the attribute defined as unique.